WH-CENTRAL is the default origin for inter-warehouse transfers in StockPilot, the example inventory agent in Anthropic's Code with Claude 2026 Workshop W5. Transfers take 3–5 days, and the question arises when one warehouse runs low while another holds surplus. Claude is directed to transfer when that delay beats the best supplier lead time, the need is roughly 200 units or less, and the warehouse with surplus has over 30 days of cover for its own needs. These conditions appear under "Transfer vs reorder" in the reorder-policy skill.